**Since the assertion is already signed, I figured we can skip client authentication on Claude's Enterprise Managed Auth token requests. Can we? And what is the `client_id` anyway?**

Don't skip it if the client has credentials. In Enterprise Managed Auth (auto-connect for connectors on Claude Team and Enterprise plans), the `client_id` in the token request is the client that Claude is registered under at your authorization server. For a Client ID Metadata Document, it's the document's URL.

When that client has a secret or key, require it on the JWT bearer token request. For a client secret, your server must accept `client_secret_post`, because Claude sends the secret in the request body of its form-encoded `POST`.